An app calling Zoom Scribe, Zoom's file transcription product, should fail fast with a clear credential error before it attempts any Zoom call, and it should count a credential as present only when the value is real. The guardrail addresses a health check that says credentials exist even though API calls keep failing. In "Common Drift and Breaks", the Scribe troubleshooting guide of the partner-built Zoom plugin in anthropics/knowledge-work-plugins, the likely cause is an environment file holding unresolved shell placeholders such as `${ZOOM_API_SECRET}` or `${ZOOM_API_KEY}`.